A logistics developer wants a script to pull shipment data from a Model Context Protocol (MCP) server at three in the morning. The server is protected, and nobody on the team will be awake to click an approval button.

The fit is the OAuth Client Credentials extension for MCP, whose identifier is `io.modelcontextprotocol/oauth-client-credentials`. It brings the OAuth 2.0 client credentials flow, defined in section 4.4 of RFC 6749, into MCP. Its purpose is machine-to-machine authentication, meaning one program proves its identity to a service on its own. With it, an automated system such as the overnight shipment script can connect to an MCP server without any interactive user authorization. The script requests an access token from the authorization server and then presents that token to the MCP server.